While browsing a discussion about employment law workflows, a software engineer at a small firm saw one participant repeatedly insulting another. He wasn't the target, and he was unsure whether a bystander could say anything or where to send it. The Code of Conduct of Anthropic's anthropics/claude-for-legal repository covers people who witness unacceptable behavior as well as those who experience it, and it gives two routes. He can contact a project maintainer directly through GitHub, or he can open an issue if the report does not need to be private. The document says all reports will be reviewed promptly and treated "as confidentially as the reporting channel allows." The degree of confidentiality therefore depends on the route, so a report that needs to stay private goes directly to a maintainer.